**Q: How much is one particular Claude Security Project costing us? Where do I look?**

Go to that Project's settings and open Usage. It shows the Project's cost for the month to date and per day. A Project is the unit of billing in Claude Security, so this is the place to see what one service or team's scanning costs. Scans are charged at direct token cost with no additional platform fee, and costs scale with the size of your repositories and how often they change. Once Claude Security is enabled, you can also set a separate spend limit for the feature. Claude Security is available in beta to Claude Enterprise accounts.